**Why is one `skill_id` in this example just `"pdf"` while the other looks like a generated ID?**

```ts
skills: [
  { type: "anthropic", skill_id: "pdf" },
  { type: "custom", skill_id: "skill_abc123", version: "latest" },
],
```

That TypeScript `skills` array mixes the two kinds of skill you can attach to an agent in Claude Managed Agents (beta). Pre-built Anthropic skills cover common document tasks (PowerPoint, Excel, Word and PDF), and you reference them by name: `pptx`, `xlsx`, `docx` or `pdf`. Custom skills are ones created in your organization through the Skills API, and you reference them by the `skill_id` from that API plus an optional `version`. The `version` field is optional on both kinds and defaults to `"latest"`.